Pull requests get opened and the user's own tests get run by several threads working at once, with Claude starting those threads after the user has described what needs doing. Both activities belong to the parallel threads of Claude Code's redesigned projects, a beta feature that Anthropic announced on September 17, 2026.